Limiting manual changes is something an organization that uses Claude Tag can do, but the limit doesn't freeze the GitHub repository lists of a Bundle. A Bundle can give Claude repository access wherever it is attached in Slack, through a write access list and a read-only list. With the limit in place, people are still able to open claude.ai and edit either list. No lock exists for the lists, so managing them through the Claude Tag API (beta, for Claude Enterprise organizations only) doesn't make the API their sole writer.